Musicians using a tour-logistics assistant often decide late in a conversation to hook up their ticketing provider, which is exposed as an MCP server. The current workaround starts a fresh chat with the new toolset and loses the earlier reasoning.

Two betas together handle this: `inline-tools-2026-09-15` and `mcp-client-2026-09-15`, the latter available on the Claude API and on Claude Models on Google Cloud (Anthropic managed). With both sent, the app appends a `role: "system"` message holding a `tool_addition` block whose `tool` has the type `tool_definition` and whose `definition` is an `mcp_toolset`. The server's connection details do not go in that message; they stay in `mcp_servers`.

The `tools` array remains exactly as the first request sent it. Because nothing already sent moves, earlier `thinking` blocks keep verifying under preserved thinking.